**Q: A vendor's NDA defines confidential information very sweepingly, and it makes me uneasy. What would the triage-nda skill look for in that definition?**

Scope is its first concern. The triage-nda skill in the Legal plugin of Anthropic's anthropics/knowledge-work-plugins repository says the definition should have a reasonable scope and not be overbroad, and it names wording to avoid: "all information of any kind whether or not marked as confidential". It also checks that the standard exclusions, which it calls carveouts, are defined. A further check looks for problematic inclusions: the definition should not treat publicly available information or independently developed materials as confidential. The skill's analysis is not legal advice and should be reviewed by qualified legal professionals.